**Consumer or commercial: which Anthropic privacy article applies?**

Whether a product is consumer or commercial decides which guidance to read about privacy rights and Anthropic's training data. Claude for Work and the Anthropic API are commercial offerings, and Anthropic addresses them separately. Claude Free, Pro and Max are consumer offerings, and Claude Code counts with them when it is used from a Free, Pro or Max account. For that consumer group, the relevant Privacy Center article is titled "Privacy rights requests relating to Anthropic's training data."